**Q: I was taught to title a chart with the metric, like "Revenue by Month," and to list categories A to Z. Does the create-viz skill do the same?**

A: It advises differently on both points. The create-viz skill in Anthropic's Data Analyst plugin asks for a descriptive title that states the insight, not just the metric, and gives "Revenue grew 23% YoY" as the preferred alternative to "Revenue by Month". Categories should be sorted by value rather than alphabetically, unless they have a natural order. The same design step also calls for readable axis labels that are not rotated 90 degrees if that can be avoided, and for legend placement that doesn't obscure the data.